A secondhand camera marketplace lets Claude look up going prices with web search through the Claude API. Some follow-up requests fail with `was found without a corresponding ... block`, and the developer's retry loop just resends them.

The error means the follow-up keeps a waiting server tool, such as `web_search`, from running. Check three cases in order and apply the first that matches:

1. The error message ends with ``but no `<name>` tool was provided`` or `is not available after the last message`. The request no longer defines the tool, so resend the same `tools` array, plus the same `mcp_servers` for an MCP tool.
2. The previous `stop_reason` was `tool_use`. Send only `tool_result` blocks, one per client `tool_use` block.
3. The previous `stop_reason` was `pause_turn`. Remove the added user message so the request ends with the paused `assistant` response.